**A Claude Code skill loads but its frontmatter name does nothing**

Typing the value from a skill's frontmatter `name:` line may fail to invoke the skill, with that value also absent from the `/` menu, even though Claude Code has loaded the skill. This happens when Claude Code refuses the frontmatter `name`, for example because it contains `<` or `>` or runs past 256 characters, and so ignores the field. The debug log identifies the case with a line of the form `<name value> is not shown for <skill>`.